`rbac_inclusion_enabled` is an optional boolean or null on the `inference_hooks_config_updated` activity in the Claude Compliance API (`GET /v1/compliance/activities`). It records whether, after the change, Inference hooks apply only to members whose role grants the Inference hooks inspection permission. Null means the setting is off, either because nothing has been saved for it or because it is not available to the organization. When it is on, three kinds of requests are not sent to the organization's endpoint: those from members lacking the permission, those not tied to a member (such as API key requests), and those from Claude in Slack conversations.